Thirty student programming submissions go out to parallel Claude agents for feedback, and an exception on number 17 wipes out the other 29 reports. Anthropic's orchestration mode example (Claude API, Python SDK) contains that kind of failure inside the one subagent, the small nested agent loop that handles a single subtask.

```python
def run_one(prompt: str) -> str:
    try:
        return journaled(prompt, lambda: run_subagent(model, prompt))
    except Exception as error:
        return f"(subagent failed: {type(error).__name__}: {error})"
```

`run_subagent` runs the loop, and `journaled` returns a stored result for an identical prompt or computes and saves one. Any exception becomes a text line with its type and message, sitting among the good results. The enclosing `run_workflow` function still reports success to the lead agent in that case. It sets `is_error` to true in one situation only, when nothing usable was supplied:

```python
if not subtasks:
    return "Workflow error: no usable subtasks were provided.", True
```